A 404 on uploading or downloading a file from sandbox code can point to key ownership, particularly when Messages API, Message Batches API, Models API or other Files API requests with the same key return 403. That pattern appears when the key belongs to another organization than the session's. It is part of the Claude API restrictions on `limited` cloud sandboxes in Claude Managed Agents (beta), rolled out gradually starting December 14, 2026.